**Zoom Video SDK on iOS: I assume the app signs its own JWT on the device. Is that what the Zoom plugin recommends?**

No. In the iOS architecture recommended by the video-sdk skill of the Zoom plugin (a partner-built Claude plugin in anthropics/knowledge-work-plugins), JWT signing happens on a server. The app's Session Store / Coordinator, the layer that sits between the SwiftUI or UIKit interface and the Zoom Video SDK, calls a Token API. The Token API then passes the request on to a server-side JWT signer, labeled "Server JWT Signer" in the architecture. So the path is store, then Token API, then signer, and the store is the part of the app that makes the token call.